To turn an ordinary description of a small business into an MGT commercial insurance quote, a licensed agent can write that description to Claude in plain language. Claude then assigns the business a classification, tests whether it fits MGT's appetite, meaning the risks MGT will take on, and works with the agent on the quote. The plugin behind this is MGT Quoting, whose Claude marketplace listing says it reaches every product the agent is able to quote on the MGT platform.